In process is one of two options for where sessions run when you deploy self-hosted workers for Claude Managed Agents (beta). With this option, the worker that claims a session also runs that session's tool calls. Those tool calls execute in one shared working directory. The alternative is sandbox per session, where a poller launches a fresh sandbox for each claimed session.